The origin-visibility rule in SEP-2640, the Model Context Protocol (MCP) Skills Extension (created 2026-04-23, status Final), concerns what the model sees. When skill content served by an MCP server enters model context, the host application MUST tag it with the identity of the server it came from. The host MUST NOT present such a skill as indistinguishable from a skill on the local filesystem. The rationale is that the model, not the host, decides whether to follow a skill's instructions, so withholding the origin would leave the requirement to treat skill content as untrusted input unenforceable at the layer that acts on it.